# Design Note: Why Local MCP Server Security Rests on Isolation

**Context.** A Model Context Protocol (MCP) server launched on a workstation runs as a normal process under the user's account. Two kinds of control can narrow what it touches: settings that the server is asked to honor, and boundaries imposed from outside the process.

**Settings are cooperative.** A filesystem allowlist in configuration works as a guardrail for honest servers. The protocol has nothing that stops a malicious or compromised server from ignoring it and reading whatever the process can reach. That reach includes credentials stored as files, such as `~/.ssh`, `~/.aws` and similar directories. Process isolation is what actually keeps those directories away from the server.

**Decision.** Treat isolation as the enforcement layer and combine it with allowlists, so that the chosen mount is the only filesystem the server can see. Isolation is the single highest-leverage mitigation: a server that could read SSH keys ends up able to read an empty directory, and this holds even when provenance checks on the package failed to catch a problem.

**Accepted limitation.** Containers are not impenetrable. They are still worth using because they remove default access to the environment, files and keychain, which is what common attacks rely on.

**Hardening path, in increasing order.**

1. Apply a seccomp profile to limit the system calls the container can make.
2. Use a Linux security module, such as AppArmor or SELinux, to limit what it can reach. Enabling the distribution's defaults often covers these first two steps.
3. Run servers under a microVM or in a separate user account.
4. Add network controls so that the sandbox cannot exfiltrate even the small amount it sees.